**Keeping the countdown after you summarize the history**

Replacing older messages with a summary in client code leaves the Claude API server with no record of the task budget already spent, so the countdown would go back to `total`. A task budget is the advisory token allowance for an agentic loop, set as `task_budget` in `output_config` under the beta header `task-budgets-2026-03-13` on supported models such as `claude-opus-5-5`. To resume from the earlier position after such a rewrite, send the leftover amount with the next request. The field that holds it is `remaining`.